**Q: What numbers did Anthropic give for TELUS?**

Anthropic gave three in its January 21, 2026 article on agentic coding trends, "Eight trends defining how software gets built in 2026." TELUS teams created over 13,000 custom AI solutions. They did so while shipping engineering code 30% faster. The time saved came to over 500,000 hours in total. TELUS appeared alongside Rakuten and Zapier as one of Anthropic's examples of organizations across industries that were balancing agent autonomy with human oversight to ship faster without sacrificing quality.